A freelance developer, Tomás, has been hired to make a customer-support app keep its place when agents hop between conversations in Zoom Contact Center. Before starting, he wants to know which parts of the Zoom plugin for Claude apply to the job, and whether he needs to deal with authentication at all.

The Zoom plugin, in the `partner-built` folder of Anthropic's knowledge-work-plugins repository, answers this in its use case "Contact Center App Lifecycle and Context Switching." The use case lists two skills as needed: `contact-center` and `zoom-apps-sdk`. A third skill, `zoom-oauth`, is listed with a condition: it applies if backend identity mapping is required.

So Tomás checks his client's design. If the app has to map identities on a backend, he works with all three skills. If it does not, `contact-center` and `zoom-apps-sdk` cover what the use case lists.